**Approving obviously safe commands quickly**

Five commands get immediate approval in the layered Bash validation example from the plugin-dev toolkit's "Advanced Hook Use Cases" reference: `ls`, `pwd`, `echo`, `date` and `whoami`. The division of labor is that a command hook quickly approves obviously safe commands while a prompt hook analyzes everything else. The test in the command hook is:

```bash
if [[ "$command" =~ ^(ls|pwd|echo|date|whoami)$ ]]; then
  exit 0
fi
```

A non-matching command reaches a final `exit 0` as well, so both paths end with the same code. The Claude Code hook script holding this logic is named quick-check.sh.